Teams wondering where to begin with an AI agent rollout, how to set up a pilot, which use cases are common, and how to spread adoption widely are the audience for a guide Anthropic wrote about putting Claude Cowork to work across a business function. Anthropic announced that guide in an article dated April 29, 2026, titled "Deploying agentic AI across the enterprise with Claude Cowork."